Task budgets, a beta feature of Claude Platform, give a model an explicit budget for an agentic loop. They are the feature to use for this purpose on Claude Haiku 5.5, because context awareness tags aren't injected on that model. The absence of those tags is a behavior change from Claude Haiku 4.5 that developers of agents should account for when migrating.